A garden-planning chat produced a year-long planting calendar across three requests, and the user now asks for a version with fewer tomatoes. The developer's draft stores each piece as a separate reply and resends the old token.

Both choices are wrong for Resumable Messages (beta header `resumption-2026-10-08`), where all responses of a turn share one `assistant` message. Once the turn ends with a value such as `end_turn`, add the last response's `content` to that message, then send the new `user` message with no token. In Python, with `final` as the last response from Claude Opus 5.6 and `messages[-1]` as the turn's `assistant` message:

```python
messages[-1]["content"] = [*messages[-1]["content"], *final.content]
messages.append({"role": "user", "content": "Redo it with fewer tomatoes."})
```

One exception applies: in the rare case of `schema_enforcement_failed`, discard the response and don't run its tool calls.